**Worked example: a freelance designer joins a Claude artifact on a Team plan**

Priya, on a Claude Team plan, owns an artifact that summarizes a product launch and pulls figures from a connected app. She invites Tomás, a freelancer outside her organization, as an Editor through an email invitation. The feature is in beta, and "Email invitations outside your organization" is on by default for Team plans.

In the Share menu, his invitation sits under Pending invites, and pointing at it shows Priya when it expires. Moving to it with the keyboard does the same. After he accepts, Tomás is listed under Guests, as on Enterprise plans; on a Pro, Max, or Ultra plan he would usually appear right after the owner.

Tomás adds a banner image and a short video. Those are the only kinds of file an outside Editor can upload, and deleting the artifact isn't within his access. He then invites his assistant, which outside Editors may do just as in-organization editors can. Priya, as owner, is notified. She would also be notified if he changed the assistant's access.

Her colleague Dana opens the artifact and finds an error where the figures should be. Shared artifacts read connected apps through the viewer's connections, and Dana can't access that data source, so Priya's data isn't shown. To show colleagues results from her own connection, Priya would need a Claude Data dashboard shared with live sharing, the exception that applies to people in her organization.

When the project ends, Priya removes Tomás and his assistant in the Share menu, and their access ends right away.